A port dispatcher opens the berth-scheduling console twenty minutes after a multiagent job began. He wants to read what the crane-allocation subagent has done so far and then watch it work. The developer has been re-fetching everything on a timer. Claude Managed Agents (beta) keeps a thread, or separate event stream, for each subagent, with one endpoint for each need:

```
GET /v1/sessions/{session_id}/threads/{thread_id}/events   ListThreadEvents
GET /v1/sessions/{session_id}/threads/{thread_id}/stream   StreamThreadEvents
```

ListThreadEvents returns paginated past events and fills the history pane; its Python and TypeScript method is `client.beta.sessions.threads.events.list`. StreamThreadEvents delivers the thread over SSE (server-sent events) through `client.beta.sessions.threads.events.stream`. The HTTP path for streaming ends in `/stream` directly after the thread ID, even though the SDK method sits under `events`. Raw requests include `anthropic-beta: managed-agents-2026-04-01`.